**Side by side: the two refusal fallback mechanisms for Claude Fable 5.2 in the Go SDK**

A refusal fallback lets another model handle a request that Claude Fable 5.2 (`claude-fable-5-2`) declined. Neither mechanism is active until a developer configures it, and without one the refused request simply stops.

| | Server-side (beta) | Client-side |
|---|---|---|
| Where | Documented only for the Claude API and Claude Models on Google Cloud (Anthropic managed) | Elsewhere |
| Configured on | The `client.Beta.Messages.New` request | The client, as middleware |
| Comes from | `Fallbacks` parameter plus a beta | `lib/betafallback` |

**Server-side.** The request carries the beta `anthropic.AnthropicBetaServerSideFallback2026_07_01` together with this field:

```go
Fallbacks: anthropic.BetaFallbacksParamUnion{
    OfBetaFallbackArray: []anthropic.BetaFallbackParam{{Model: anthropic.ModelClaudeOpus4_8}},
},
```

If the request meets a policy decline, the listed model, Claude Opus 4.8 in this case, re-serves it within that same call. Code for `claude-fable-5-2` on the two documented platforms should include both pieces by default.

**Client-side.** Registration uses `option.WithMiddleware(betafallback.BetaRefusalFallbackMiddleware(...))`. The middleware tracks state for each conversation, and the program supplies that state with `betafallback.WithBetaFallbackState(&betafallback.BetaFallbackState{})`.

Argument order matters for this mechanism. In a client built with a `vertex.With...` or `bedrock.With...` option, the middleware goes into `anthropic.NewClient` before that option. Listed after it, or attached to a single call, the middleware has no effect and gives no sign of the problem.